**Turning off background execution in Claude Code**

Suppose you want Claude Code to stop running commands in the background. Be aware that switching this off takes away more than background Bash commands: the `Ctrl+B` shortcut goes too, and so do other background features, including running skills in the background. Two routes lead to this state. One is starting Claude Code in bare mode. The other is giving the value `1` to an environment variable named `CLAUDE_CODE_DISABLE_BACKGROUND_TASKS`.

```bash
CLAUDE_CODE_DISABLE_BACKGROUND_TASKS=1
```